**`BetaComputerToolsetOptions` and the driver constructor**

`BetaComputerToolsetOptions` is the type of the options that a TypeScript desktop driver forwards to its parent, the beta class `BetaAbstractComputerToolset20260801`, through `super(options)`. The same constructor can store your own desktop wrapper, typed `Display` below, for the tool methods to use. An instance built this way is listed directly as `tools: [desktop]` in `client.beta.messages.toolRunner`.

```typescript
import {
  BetaAbstractComputerToolset20260801,
  type BetaComputerToolsetOptions
} from "@anthropic-ai/sdk/helpers/beta/toolsets";

class MyDesktop extends BetaAbstractComputerToolset20260801 {
  constructor(
    private display: Display,
    options: BetaComputerToolsetOptions = {}
  ) {
    super(options);
  }
}
```